A freelancer who sells a Claude-based wedding speech drafter has one evening to show a client whether a new system prompt beats the old one. He has pass/fail grades for each test request and nothing else: no written rubric, no list of timing columns, no overall conclusion.

That is enough for a hillclimb eval report. Its data file, `state.json` (schema v2), requires only three arrays:

```ts
{
  metrics:  Metric[],   // what each example is graded on
  variants: Variant[],  // baseline first
  examples: Example[],  // every row in the eval set
}
```

His pass/fail grade becomes one metric with `kind: "binary"`. The old prompt goes first in `variants` as `"baseline"`, and the new prompt follows as `"v1"`. Every test request is a row in `examples`. The top-level fields `source`, `perf_fields`, `metrics_md` and `summary` are optional, and the report renders without them.